Routines in Claude Tag, Anthropic's product for working with Claude in Slack, handle recurring work: a user describes the outcome once, and Claude runs it every time and posts the result where the team already works. Anthropic's November 2026 Claude Tag guide for startups sets this routine reporting apart from reactive use cases, in which something happens and Claude responds. Routine reporting is work Claude owns on a schedule, the way a teammate owns a recurring deliverable.